**Worked example: one Java client, two endpoints, two execution styles**

An application using the Anthropic Java SDK sends most requests to the Claude API's standard address. One feature must go to another host with a higher retry count, and another feature must not wait for its response. A first draft might build three clients, but an application should have only one, because every client owns a connection pool and thread pools that work more efficiently when shared between requests.

Start with the shared client. `AnthropicClient` is synchronous, and unless `baseUrl()`, the `anthropic.baseUrl` system property or the `ANTHROPIC_BASE_URL` environment variable says otherwise, its base URL is `"https://api.anthropic.com"`. The credential options have no default: they are `apiKey()` (`anthropic.apiKey`, `ANTHROPIC_API_KEY`) and `authToken()` (`anthropic.authToken`, `ANTHROPIC_AUTH_TOKEN`).

```java
AnthropicClient client = AnthropicOkHttpClient.fromEnv();

MessageCreateParams params = MessageCreateParams.builder()
    .maxTokens(1024L)
    .addUserMessage("Hello, Claude")
    .model(Model.CLAUDE_OPUS_5_6)
    .build();
```

For the feature with different settings, derive a variant with `withOptions()`, which is available on any client or service:

```java
AnthropicClient clientWithOptions = client.withOptions(optionsBuilder -> {
    optionsBuilder.baseUrl("https://example.com");
    optionsBuilder.maxRetries(42);
});
```

`clientWithOptions` runs on the same connection and thread pools as `client`. The original is left untouched, so other code that holds `client` keeps its base URL and retry setting.

For the feature that must not wait, switch execution style with `async()`:

```java
CompletableFuture<Message> message = client.async().messages().create(params);
```

Where the synchronous call returns a `Message`, this one returns a `CompletableFuture<Message>`. All three needs are met from the one client that was built at startup.